Greeting an agent and catching everything it emits in response takes a fixed sequence in Claude Managed Agents. Attach to the session's events, deliver the text, and only then start reading. With the TypeScript SDK, and `session` as an already created session, it looks like this:

```ts
// 1. open
const stream = await client.beta.sessions.events.stream(session.id)
// 2. send
await client.beta.sessions.events.send(session.id, {
  events: [{ type: 'user.message', content: [{ type: 'text', text: 'Hello' }] }],
})
// 3. consume
for await (const event of stream) { /* ... */ }
```

Step 1 has to precede step 2, or early events may be missed. The calls involved are `events.stream()` and `events.send()`.